While a customer's application to Anthropic is under way, the platform treats them as a customer without Enterprise Frontier Safeguards (EFS). That holds as the platform creates the user profile, sends the application instructions and enrollment link, polls the feature statuses, and then sets up the customer's bucket and key. It changes at the fifth and final step of this Claude Platform flow, which is adding the user profile ID to every request in the `anthropic-user-profile-id` header.